**`allowedChannelPlugins` replaces the default channel allowlist**

`allowedChannelPlugins` is a managed setting with which Team, Enterprise, and Console admins replace the Anthropic-maintained allowlist for Claude Code channels. Channels are research preview MCP servers, installed as plugins, that push events into a running session. Without the setting, any plugin on Anthropic's list can register as a channel. With it, admins can restrict which official plugins are allowed, approve channels from their own internal marketplace, or do both. The setting requires `channelsEnabled: true`.